# Troubleshooting: web pages and drawings don't load in Chat (Claude Desktop on 3P)

These entries cover Chat conversations in Claude Desktop on third-party (3P).

## Claude can't fetch any web page

*Possible cause 1: no allowlist.* Web fetch checks each request against `allowedEgressHosts`, the allowlist of hosts. When no allowlist has been configured, fetch is disabled altogether. Configure the list with the hosts that users need. Sandbox settings are not the place to look, because web fetch runs in the app on the device and never inside a sandbox.

*Possible cause 2: the tool was disabled.* The settings `disabledBuiltinTools` and `builtinToolPolicy` apply to Chat the same way they apply to tasks and Code sessions. An administrator who added `"WebFetch"` to `disabledBuiltinTools` with tasks in mind has removed web fetch from Chat too. The one difference between surfaces is that an entry for a web tool can leave Code out or cover Code alone.

## Claude fetches a host that isn't on the allowlist

Check whether Web Fetch is routed through your own MCP server. In that setup your server performs the fetch and `allowedEgressHosts` doesn't apply. A `"WebFetch"` entry doesn't remove web fetch from Chat in that setup either.

## A chart or diagram can't load a library

Claude can draw charts, diagrams and question forms inside the conversation. The frame that holds a drawing can reach at most a few public library sites, and it reaches each one only if `allowedEgressHosts` allows that site. Compare the site with your list.

## Clicking a drawing opened a web link, or Claude showed answer choices

Both are expected. A click in a drawing can open a web link, and the `AskUserQuestion` tool lets Claude present multiple-choice clarifying questions.